Claude Duet (research preview) takes on larger jobs the same way as small ones, through a message. The person describes what they need, and Claude Duet works out which apps to use and how much effort the job takes. Bigger results come back as files to review and edit, such as a research brief, a financial model, a slide deck or a dashboard. These larger tasks require more model turns and background work, so they use more of the plan's limits than a quick request does.